**Questions founders may have about `/wrap-up`**

*What is it?* `wrap-up` is a Claude Code skill, at version 0.2.0, in the GitHub repository anthropics/launch-your-agent. It closes out a Claude Managed Agent build or checks in on one later. A run updates the overview page, recaps each primitive the founder owns, displays the run log and live status, proposes 1–2 upgrades tailored to the build, and sweeps for hygiene problems.

*Why might the hygiene sweep say nothing?* The skill instructs Claude to fix what it can silently. A finding is raised only if it needs action from the founder or alters how they use the agent. An API key that touched chat is one such case, since it should be rotated. A literal date that cannot be patched without the founder's approval is another.

*It suggested a "generated interface". What does that mean?* The term refers to a page or small app built by Claude Code in a follow-up session, and it is proposed only when it fits the way the founder will use the agent. It might present results as charts, act as a viewer that retrieves outputs and verdicts through the Files/Sessions API, or give the founder a simple means to start a run, steer the agent and respond to its confirmations.

*Where does the agent live afterwards?* The skill's closing line answers this. Everything is in the founder's Console, reached at platform.claude.com → Managed Agents, in the workspace of the API key. The build folder can recreate the agent anywhere using `LAUNCH.md`, and `/wrap-up` can be run again for a fresh picture.